The Epiq Discover tools for Claude follow a two-stage workflow: resolve the project first, then act. Two tools handle the first stage on the Epiq Discover eDiscovery platform:

```
list_projects
set_active_project
```

Once the project is resolved with these, Claude moves on to the actual work, such as searching, browsing files, retrieving documents or generating reports.